# The Life of a PKCE Code Verifier in an Android App Using Zoom OAuth

PKCE (Proof Key for Code Exchange) protects OAuth 2.0 public clients such as mobile apps with a random string called the code verifier. These are the stages the verifier passes through in the PKCE guide of the Zoom plugin, found in Anthropic's knowledge-work-plugins GitHub repository.

**Stage 1, creation.** The Kotlin example imports `java.security.SecureRandom` and `android.util.Base64`, draws 32 random bytes and encodes them:

```kotlin
val bytes = ByteArray(32)
SecureRandom().nextBytes(bytes)
val verifier = Base64.encodeToString(bytes, 
    Base64.URL_SAFE or Base64.NO_WRAP or Base64.NO_PADDING)
```

**Stage 2, format check during testing.** The guide's format test applies the regular expression `/^[A-Za-z0-9_-]+$/` to the verifier and also to the code challenge, which is the hash derived from it. Each should match, so neither may hold anything but letters, digits, underscores and hyphens.

**Stage 3, storage.** The app creates EncryptedSharedPreferences with `EncryptedSharedPreferences.create(...)` and writes the value with `encryptedPrefs.edit().putString("pkce_verifier", verifier).apply()`.

**Stage 4, authorization.** The authorization request carries the code challenge and its method. The guide marks sending the verifier in that URL as a mistake.

**Stage 5, token exchange.** The original verifier now goes to Zoom. In the guide's curl test, this is a POST to `https://zoom.us/oauth/token` with `Content-Type: application/x-www-form-urlencoded` and an `Authorization: Basic` header containing `CLIENT_ID:CLIENT_SECRET` in base64. The verifier travels in the `code_verifier` form field, beside `grant_type=authorization_code`, `code` and `redirect_uri`. A successful call should return `access_token`, `refresh_token` and further fields.